A product manager at a log-monitoring service is writing the onboarding checklist for customers whose agents in Claude Managed Agents will call the service's MCP server. Many customers keep separate staging and production accounts, and some want only certain agents let in.

Access works through workload authorization grants, short-lived JWTs identifying an agent, in beta and available by request. Besides collecting the customer's issuer URL, the one-time onboarding includes these items:

- **Scopes:** tell the customer which ones to request.
- **Account identifiers:** because customers can hold several accounts, give each account an identifier such as `acme-prod`, which the customer sets as `aud_tenant`.
- **Policy controls:** provide a way for the customer to decide what agents may do, either with one policy for all agents or narrowed by workspace or agent ID.